A contractor building an internal admin tool wrote one generic helper that adds, enumerates and removes items for every resource it touches. On two parts of Claude Tag, the methods that the helper expects are missing. The two are the `plugins` and `repositories` sub-resources of a Claude Tag bundle, both beta in the Anthropic Python SDK. Neither has `create`, `list` or `delete`. Each offers only `retrieve` and `update`, and both methods are addressed by `bundle_id`, the ID of the bundle, with no ID for an individual plugin or repository. The helper needs a separate branch that reads and updates at the bundle level, where `client` is the SDK client and `params` holds the request parameters:

```python
bundles = client.beta.organization.claude_tag.bundles
bundles.plugins.retrieve(bundle_id)
bundles.plugins.update(bundle_id, **params)
bundles.repositories.retrieve(bundle_id)
bundles.repositories.update(bundle_id, **params)
```